An operations lead is taking inventory of everything that the team's Claude setup can call. He has already logged the tools for trades, wallets, trader rankings and price forecasts from a prediction market plugin, and he wants to finish the list.

The remaining tools in the Polywhaler plugin for Claude cover markets and a few other areas. Six of them are list_markets, list_crypto_markets, list_outcomes, list_insider_events, list_oracle_editions and get_black_swan_status. The other two are get_active_methodology and get_usage.

Some context belongs beside the names. Black Swan is Polywhaler's tail-risk radar, and the plugin's crypto data covers Polymarket's crypto price markets. One tool has "insider" in its name, so he should record Polywhaler's statement that a high trade score is not evidence of insider trading. All eight tools are read only, and each call counts as one request against the Polywhaler account's daily API quota.